**Q: Can I just take the length of `deleted_version_ids` on a `claude_skill_deleted` activity to count how many skill versions were removed?**

Use `versions_deleted` for that. On the Compliance API's `claude_skill_deleted` activity, returned by `GET /v1/compliance/activities`, `versions_deleted` is the exact count of versions that a cascading skill delete removed in the same request as the skill. The `deleted_version_ids` array is capped: it lists at most the newest 1000 IDs. To detect truncation, compare the two. If `versions_deleted` exceeds the length of `deleted_version_ids`, the list is incomplete. For example, deleting a skill with 1,200 versions gives `versions_deleted` of 1200 and no more than the newest 1000 IDs in the array. Both fields are optional, and `versions_deleted` can be `null`.